**My understanding is that the DataHub plugin for Claude is read-only and just looks things up. Correct?**

That's mistaken: it can change metadata too. According to its Claude marketplace listing, DataHub's MCP server can apply tags, glossary terms, owners and descriptions at scale. The tools for editing metadata include add_tags, add_terms, add_owners, add_related_terms, add_structured_properties and remove_domains. These sit next to the lookup side of the server, which covers searching datasets, dashboards and pipelines and tracing lineage, so an AI agent using the DataHub plugin can both read context and write metadata back.